Opening the mounted token file and stuffing its contents into a header did not seem right to the author of a Python tool that names paint colors for a hardware store. She wants to hand the file's path to the client and print Claude's reply.

With Workload Identity Federation configured, the Anthropic Python SDK exchanges the JWT in that file for a short-lived Anthropic token. The path goes into `IdentityTokenFile`, which is the `identity_token_provider` of `WorkloadIdentityCredentials`, which in turn is the `credentials` argument of `Anthropic`. All three names import from `anthropic`.

```python
from anthropic import Anthropic, WorkloadIdentityCredentials, IdentityTokenFile

client = Anthropic(
    credentials=WorkloadIdentityCredentials(
        identity_token_provider=IdentityTokenFile(
            "/var/run/secrets/anthropic.com/token"
        ),
        federation_rule_id="fdrl_...",
        organization_id="00000000-0000-0000-0000-000000000000",
        service_account_id="svac_...",
        workspace_id="wrkspc_...",
    ),
)

message = client.messages.create(
    model="claude-opus-5-6",
    max_tokens=1024,
    messages=[{"role": "user", "content": "Name a pale gray-green paint."}],
)
print(next(block.text for block in message.content if block.type == "text"))
```

The last line prints the first text block of the response.